**Q: During a long financial analysis chat with Claude I tend to vary my wording, saying "revenue" in one message and "sales" or "top line" in the next. Should I care about that?**

Yes. One tip for efficient financial prompting with Claude is to use consistent terminology throughout the analysis. Pick a term for each metric at the start and keep it in every later message. If your first prompt asks for Microsoft's "revenue" and "operating margin," use those same names when you ask for growth rates or comparisons afterward. This fits with the broader practice of putting exact metric names in your financial prompts.